**Local edits that never reach a read-only store**

A file in a read-only memory directory may look modified on disk in a Claude Managed Agents (beta) self-hosted sandbox, then get replaced when the store next changes remotely, with the modification never having been uploaded. Such an edit can exist because the `access: "read_only"` refusal applies to the `write` and `edit` tools, while shell commands face no local block. This is the outcome for changes made through `bash`.